A rolling mean trails behind a change of season, so a forecast horizon that spans a boundary should lean toward the subagent route. Outdoor gear shifts sharply: a 1.5–2.0× lift for tents, sleeping, stoves and water filtration in the Jun–Aug peak, preceded by 1.3–1.6× for footwear, packs, rain shells and trekking poles in Mar–May. Sep–Oct raises insulated apparel, optics and headlamps, promos are heaviest in Nov–Dec, and volume bottoms out in Jan–Feb. These expectations make up the seasonal calendar of the `forecasting` skill in the StockPilot workshop.